**If I read every callout on the drawing, I still include `unreadables`, just empty. Correct?**

Correct. The geometry estimate contract of the claude-for-manufacturing plugin requires `unreadables` but lets it be empty, and an empty list means everything was read. When it has entries, each says what could not be read, where, and why it matters. `questions_for_estimator` is likewise required and may be empty. It holds inferred datums, assumptions in the operation list, and anything the estimator must rule on at Gate 3, where the draft is confirmed or declined.

The `tolerances` list is also required and records every tolerance read, each with `characteristic`, `value`, `reading_basis`, `source_ref` and `key_characteristic` (the drawing's KC label or null).